**Can someone show me a working curl call that sets up a Slack channel for Claude Tag and turns Claude on? I'm unsure which headers it wants.**

Send a POST to the beta Set Up Slack Channel endpoint:

```bash
curl https://api.anthropic.com/v1/organizations/claude_tag/slack_channels \
    -H 'Content-Type: application/json' \
    -H 'anthropic-version: 2026-10-21' \
    -H 'anthropic-beta: experimental-claude-tag-2026-10-21' \
    -H "Authorization: Bearer $ANTHROPIC_API_KEY" \
    -d '{
          "slack": {
            "channel_id": "C0456EFGH",
            "workspace_id": "T0123ABCD"
          },
          "settings": {
            "enabled": true,
            "instructions": "Keep replies short."
          }
        }'
```

The API key travels as a bearer token in `Authorization`. The `slack` object holds Slack's own identifiers: the channel ID starts with `C` or `G`, the workspace ID starts with `T`, and your organization must own that workspace. The `settings` object is optional. Here it turns Claude on in the channel and stores a short instruction.